**Redirects and remote MCP server addresses**

Claude Desktop on 3P (third-party) does not follow a redirect from a remote MCP server to another address, with one exception: a redirect that only adds or removes a trailing slash. An administrator therefore enters the HTTPS address where the server finally answers. That address goes in `url`, a field that `http` and `sse` entries in `managedMcpServers` must include.